After flipping the project switch in Anthropic's Verification Portal, a developer at a recipe-scaling tool for commercial bakeries plans to enable the Claude models on the Google side that afternoon and start testing.

That would be too early. For Enterprise Frontier Safeguards (EFS), the beta feature that stores retained prompts and responses in the platform's own bucket, Google must enroll the project too. On Claude Models on Google Cloud (Google managed), that request goes through the Anthropic account team. The order for the project that calls Claude is:

1. Ask the Anthropic account team to have Google enroll the project in EFS.
2. Hold until that team confirms.
3. Turn on the `aiplatform.googleapis.com` service, and enable in Model Garden the models that the tool will use.
4. Let 15 minutes pass before sending any request.